**Max page size for Claude Tag's Slack channel list?**

100. The `limit` query parameter on `GET /v1/organizations/claude_tag/slack_channels`, the beta List Slack Channels endpoint in the Claude API, sets how many items come back per page and accepts values from 1 to 100. Leave it out and you get 20 per page.

```
GET /v1/organizations/claude_tag/slack_channels?slack_workspace_id=T0123ABCD&limit=100
```

A workspace with more set-up channels than that needs further requests, using the response's `next_page` cursor as `page`. Note that `limit` is ignored when you also pass `slack_channel_id` to look up a single channel.